### `anthropic` package as the recommended event client

The `anthropic` Python package, installed with `pip install anthropic`, is the recommended way to receive Claude Managed Agents session events. Its `client.beta.sessions.events` namespace offers `list` for polling and `stream` for live events, and it is preferred over direct API calls made with `requests` or `httpx`. Raw HTTP has a known trap: timeouts in those libraries reset on every byte and do not cap a call's total duration.

```python
import anthropic

client = anthropic.Anthropic()
events = client.beta.sessions.events.list(session_id=session.id)
```